A security reviewer at a map-making startup wants to know what stops a crafted request from steering the Claude link toward some unrelated internal machine. The concern is server-side request forgery, and a Claude Enterprise MCP tunnel addresses it with a limit on the addresses that the stack's proxy can reach.

In the Helm chart's `values.yaml`, place an `upstream` key next to `routes` and give it an `allowed_ips` list:

```yaml
gateway:
  config:
    routes:
      tiles: http://10.0.12.7:9000
      places: http://10.0.12.8:9000
    upstream:
      allowed_ips:
        - 10.0.12.7/32
        - 10.0.12.8/32
```

Entries are IPv4 ranges, and each should be as narrow as it can be while covering the routed servers. The list is a replacement for the default private ranges, not an addition to them, so every server with a route must fall within it, including an authorization server if one is routed.